An IT lead at a logistics company set up single sign-on for Claude through PingOne. Seats were provisioned automatically, and staff passed the Ping login screen, yet none of them reached the company workspace.

The explanation lies in how Claude pairs a login with a seat. Email is the primary identifier, and Claude requires an exact string match between the email that SCIM (automated user provisioning) sent and the email asserted at SAML or OIDC sign-in. PingOne and PingFederate allow attribute mapping at several levels: directory, IdP adapter, SP connector and application. SCIM and SSO can take different paths through those levels. When they draw on different user attributes, two different values reach Claude and access is blocked. The lead should check which attribute feeds each path. This applies to Enterprise plans and Console organizations that use SCIM provisioning.